`GET /v1/compliance/apps/sessions/remote/{session_id}/messages` returns the transcript of one remote session, such as a Cowork session in the cloud. Its companion, `GET /v1/compliance/apps/sessions/remote`, lists session metadata. Together they support eDiscovery (electronic discovery) exports and data loss prevention (DLP) enforcement for Claude Enterprise organizations. Both Compliance API endpoints are read-only and require a Compliance Access Key with the `read:compliance_user_data` scope, passed in the `x-api-key` header. A call authenticated with an Admin API key (`sk-ant-admin01-...`) returns 403 Forbidden.